Two engineers at a marina-booking company disagree over which Claude model is "fastest" for their berth-assignment assistant. One cites how soon the first token arrives, the other how quickly tokens stream out. Neither figure says how long a boater waits for a confirmed berth.

On Claude Platform, the measure for choosing between models on latency is seconds per completed task, taken on an eval, with output tokens per task shown alongside. The reason is that a faster model isn't automatically a faster task. A model with a shorter time to first token and a higher output speed can give that advantage back by writing several times as many tokens or taking more calls, and a more capable model sometimes finishes in fewer turns.

The engineers should run each candidate through the same eval of berth bookings and put those two numbers side by side.